# Annotated dialogue: a junior engineer's first change with Claude Code

Marco, a junior engineer, sits with Lena, the team's Claude Code champion, meaning the colleague who helps others start using the tool.

**Marco:** My lead worries that this will make juniors like me weaker.

**Lena:** Then start by having it teach you. Ask what the file does before you ask for any edit.

She has him type the following, substituting his file for `@file`:

```
Explain @file and where it is called from
```

*Claude Code works well as an explainer when used this way. The habit to encourage in junior engineers is understanding a file and its call sites first and changing it second.*

**Marco:** This is production code, though. I don't trust AI with it.

**Lena:** Nothing should land unread, I agree. Press Shift+Tab until you see "plan". Claude will lay out what it intends to change and wait for your approval. After that you review the diff as usual.

*Plan mode plus ordinary diff review means the engineer has inspected everything that gets applied. A pull request is held to that same standard.*

**Marco:** When I tried it last time, it hallucinated.

**Lena:** Did you point it at the files or paste the error?

**Marco:** No.

**Lena:** Let's run `/init` to generate a `CLAUDE.md` file, then send your old prompt again with the files @-mentioned and the real error output included.

*An apparent hallucination in Claude Code is usually a context problem, not a model problem. Referencing the relevant files with @, running `/init` and supplying the actual error output typically fix it.*